`web_search_20260318`, a version of the Claude API web search tool, adds the `response_inclusion` parameter, which that version and later ones accept. The parameter governs how search result blocks appear in the API response in one case: when a completed code execution call in the same response consumed the result. That case arises with dynamic filtering, where Claude's code filters search results. When the parameter is left unset, its value is `"full"`.

```json
{"type": "web_search_20260318", "name": "web_search", "response_inclusion": "full"}
```